**Create External Storage (Claude API)**

Create External Storage is a beta Organization endpoint in the Claude API that registers a bucket located in the organization's own cloud account.

```
POST /v1/organizations/external_storage
```

The newly registered storage is saved as `pending_configuration`. Verification comes when the storage is activated, which is a separate call to `POST /v1/organizations/external_storage/{external_storage_id}/activate`.